**New to this. Can I submit my connector to the Claude directory without leaving Claude?**

You can. Anthropic announced on June 8, 2026, that connectors can be submitted to the Claude connector directory in-app, meaning from inside Claude. The news came in the Claude changelog entry titled "See how your connector performs across Claude", the same entry that introduced a dashboard for published connectors. Once your connector is published in the directory, that dashboard, which launched as a public beta, shows its adoption, errors and latency across Claude products. Viewing it requires Admin or Owner access on a Team or Enterprise plan, though Enterprise Owners can delegate access with a custom role.